**Reopening a project with 35 saved attachments**

A document assistant stores, in its own database, the Claude Files API IDs of 35 files tied to a project. When the project is reopened, the app wants the status of those 35 and nothing else. Walking the whole paginated file list would be wasteful, since any set of 100 or fewer known IDs fits in a single list call. That call never has a follow-up page (`next_page` is `null`) and must leave out both `limit` and `page`. The feature is the `ids[]` query parameter.